`sandbox_egress_restricted` is an error code that the Claude API's Update User endpoint can return. It comes with HTTP status 403, and it appears in the response body as the value of `error.details.error_code`. Update User is the endpoint at `POST /v1/organizations/users/{user_id}` that updates a member's organization role. Besides this specific code, the endpoint can also return the Claude API's general HTTP errors, as any method can.